Later steps of a Claude Code migration take their work queue from markers left in the translated code, which is why the marker format must stay exactly the same everywhere. Each deferred decision gets one of three greppable tags, and each escape-hatch use gets a fourth:

```
TODO(port):
PERF(port):
BUG(port):
SAFETY:
```

The requirement comes from the RULEBOOK.md template in Anthropic's Claude Code Migration Kit.